On his first day maintaining a school district's Zoom chat bot, Mateo starts the app and is told his app's ID or secret is wrong. The exact message is "Invalid client_id or client_secret". The Team Chat troubleshooting guide in the Zoom plugin, a partner-built Claude plugin in Anthropic's knowledge-work-plugins repository, gives two possible causes: the credentials are incorrect, or they belong to the wrong environment, meaning development versus production. The guide's fix has three steps. First, Mateo verifies that the credentials in his `.env` file match those shown in Zoom Marketplace. Second, he checks that he is using the Development credentials rather than the Production ones. Third, if it is still needed, he regenerates the Client Secret.